The telemetry service for a fleet of delivery drones is written in Go, and its developer keeps every helper binary under the Go toolchain. She would like her terminal access to the Claude API to be built the same way.

`ant`, the command-line tool for the Claude API, can be installed from source with `go install`. This route requires Go 1.26.11 or later, so an older toolchain has to be upgraded first.

```bash
go install github.com/anthropics/anthropic-cli/v2/cmd/ant@latest
```

The binary lands in `$(go env GOPATH)/bin`. The shell finds it only when that directory is on `PATH`, so if it isn't there yet, she adds it:

```bash
export PATH="$PATH:$(go env GOPATH)/bin"
```

Running `ant --version` then checks the installation. Note the `/v2/` segment in the module path when copying the command.